**Keeping the closing feedback prompt optional**

A feedback request at the end of a TRES session should never feel like a mandatory survey. To keep it light, Claude is instructed to ask casually whether the user has feedback on the session and to offer to log it for the team in 30 seconds. A "no" ends the matter with "No worries, have a great day!" A reply with substance leads into a quick run of the guided flow, without repeating questions the conversation already answered. These instructions form Step 0 of `tres-request-skill-update` in the TRES Finance plugin for Claude Code.